**`usage.iterations` in Claude API responses**

`usage.iterations` is a list that reports token usage pass by pass. It matters when a request compacts before answering, as happens with threshold compaction (beta `compact-2026-01-12`), where earlier turns are condensed into a summary inside the request that crosses the limit. Such a request makes two passes, and each gets an entry. This Python line, where `m` is the response message, uses the list when it is present and falls back to the overall `usage` otherwise.

```python
passes = getattr(m.usage, "iterations", None) or [m.usage]
```